**Restricting which claude.ai organizations users import from**

An administrator of Claude Desktop on third-party (3P) can limit imports to specific claude.ai organizations. Under that restriction, signing in to claude.ai becomes the only route through the import wizard: personal accounts and unlisted organizations are rejected, and the choices for a downloaded export file and for earlier sessions on the same computer are disabled. The administrator applies it by naming the permitted organizations in `allowedOrganizationUuids`, which sits under `claudeAiImport` in the managed configuration.